A support engineer traces a run of failed calls to a server that rejects any request in which the caller doesn't say which application it is. The server's author had assumed that the caller's identity would always be there.

That assumption no longer holds in the Model Context Protocol (MCP). After SEP-2575 ("Make MCP Stateless", created 2025-06-18) reached Final status, PR #3002 made client identity optional request metadata. The key, carried in a request's `_meta`, is:

```
io.modelcontextprotocol/clientInfo
```

Optional does not mean discouraged: clients SHOULD include it on every request unless they are specifically configured not to do so. The server therefore needs to cope with requests that omit it, and client authors should send it by default. The current MCP specification holds the up-to-date requirement.